**Questions and answers: ES256, RS256 and Sign in with Claude ID tokens**

Signing in with Claude is in beta, so the behavior described here can change.

*Why does the ID token carry a signature at all?*
Anthropic signs the ID token from every sign-in with Claude so that the receiving app can confirm the token is real.

*Which algorithm will my app see?*
There are two possibilities, ES256 and RS256. An app receives ES256 signatures until someone switches it to RS256 in the Claude Console.

*I set my auth library to RS256. Will Anthropic now send RS256 tokens?*
No. The option in a library or service controls only what that software accepts. Anthropic's signing changes through one control alone: the app's **ID token signing algorithm** setting in the Claude Console.

*How quickly does a Console switch to RS256 show up in tokens?*
It takes effect within 2 minutes. Before it has taken effect, any given ID token might be signed with ES256 or with RS256, so accept both if you can. A library limited to a single algorithm might reject a sign-in during that time.

*Does the switch cover only new sign-ins?*
It covers sign-ins and refreshes alike.

*What happens to `sub` and to refresh tokens that were already issued?*
The switch doesn't change `sub`, and it doesn't revoke refresh tokens.

*The signature verified. Is my app finished with the token?*
One step remains. Once the signature passes, the app checks the ID token's claims.